After a mobile app was retired, its team archived the notes that their code-review agent had kept across sessions. Months later a developer wants to look up an old convention, and a teammate recalls that a token was once written into one of the files. They assume that the archive has locked them out.

It hasn't. An archived Claude Managed Agents memory store (public beta) refuses new session attachments, store updates and memory writes, but several operations remain open through the API. The team can still read its memories, the individual text files, to find the convention. They can delete the memory with the token and redact its past memory versions, the immutable `memver_...` snapshots made at each change. When nothing more is needed, they can delete the store itself. Unarchiving it is not possible.